Two options exist for a company that wants control of the sandbox, the isolated environment in which its agents work: run it on the company's own infrastructure, or use a managed provider. Anthropic supports both, leaving customers to supply their own setup and decide its location and how it runs. The product offering this choice is Claude Managed Agents, which Anthropic's post of September 28, 2026 described as "available today."